Before approving a rollout, a tech lead at a logistics startup asks whose GitHub identity Claude will use when it clones and pushes from the company's own servers. The team runs Claude Code cloud sessions on runners inside its network, through a self-hosted environment (public beta on Team and Enterprise plans), with `--use-anthropic-git-proxy` set.

That flag turns on the Anthropic git proxy, also called Anthropic-managed git. For each session Anthropic serves, the runner's clone and the session's own fetches and pushes travel through Anthropic, authenticated with the session's own short-lived token. The GitHub credential that Anthropic uses depends on the kind of session:

* User sessions use the GitHub OAuth token stored for the session's creator.
* Bot and agent sessions use the organization's GitHub App installation token.

Anthropic decides per session whether to serve git, and it serves only sessions whose repositories are all on github.com.